Rafael's script for a construction firm toggles activity recording in the firm's Claude organization. At the moment every failure prints the same "request failed" line, and the on-call staff cannot tell one problem from another.

The Claude API's Update Compliance Settings endpoint, `POST /v1/organizations/compliance_settings`, gives him a field to branch on. Its endpoint-specific codes appear as the value of `error.details.error_code` in the response body, and there are two:

- `compliance_api_in_use`, with HTTP status 400. The Compliance API cannot be disabled because the organization has a feature that requires it. The error message says which feature, and Anthropic support can help.
- `sandbox_egress_restricted`, with HTTP status 403.

Rafael can log the code alongside the status and message for each case. He should also keep a fallback branch, because this endpoint, like any method of the Claude API, can return the general HTTP errors as well.